Claude Haiku 5.5 stands alone as the Haiku model listed for threshold compaction on three platforms: Claude Models on Google Cloud (Google managed), Microsoft Foundry (hosted on Anthropic) and Microsoft Foundry (hosted on Azure). Each offers the feature in beta through the Messages API, where it summarizes older context once input tokens reach a trigger. Claude Haiku 4.5 appears on none of these three lists.